**Q: What does the project.json for a Clinical Trial Forecast run contain at the top level?**

A: The `forecast_scope.md` prompt of the Clinical Trial Forecast skill, part of Anthropic's anthropics/life-sciences repository, asks Claude for a `project.json` configuration with eleven top-level fields:

```
title
scope_label
public_thesis
focal_trial
indication
target
asset
report
simulation
registry
notes
```

Among them, `title` is a short report title naming the trial, the drug and the indication; `scope_label` is one line naming the drug's mechanism class and the indication; `target` is the drug's biological target; and `notes` is a short paragraph on how Claude read the request. Claude must return the result as JSON matching the project schema exactly.